Planning a Shopify email flow means settling elements such as its triggers, who is eligible, the delays, the exits and the copy. For welcome, cart or checkout recovery, post-purchase and win-back flows, the Claude marketplace plugin Shopify Sales & CRO Skills - Automations.app includes a skill that fits the plan to the merchant's consent rules and storefront URL. It is named shopify-email-automations.